A design agency pays for Claude for Teams, yet its operations manager, Elif, keeps finding developers logged in to Claude Code with personal claude.ai accounts on company laptops. Reminder emails haven't fixed it.

Two Claude Code keys in managed settings handle this. `forceLoginOrgUUID` requires claude.ai logins to belong to a specific Anthropic organization, and `forceLoginMethod` set to `"claudeai"` directs developers to the claude.ai sign-in. Claude for Teams and Claude for Enterprise organizations find their ID at claude.ai/admin-settings/organization.

```json
{
  "forceLoginMethod": "claudeai",
  "forceLoginOrgUUID": ["xxxxxxxx-xxxx-xxxx-xxxx-xxxxxxxxxxxx"]
}
```

Elif deploys this `managed-settings.json` through device management tooling. Claude Code then reports an error for a claude.ai login to any other organization. The check has exceptions: `claude setup-token` and `/install-github-app` enforce only `forceLoginMethod`, and saved Claude Console credentials aren't checked for their organization at startup.